Kwame restarted his computer over lunch and is about to try a workflow on his own machine again. He can't remember whether the container software came back up after the reboot.

It matters for his work on Claude Code Action, Anthropic's Claude Code action for GitHub pull requests and issues. The contributing guide in anthropics/claude-code-action lists Docker as a prerequisite for running GitHub Actions locally, alongside act, a tool that the project's test script installs automatically. Under its common issues, the guide says to make sure Docker is running before using `act`, and it gives a command for checking:

```bash
docker ps
```

Kwame runs that check first. If Docker turns out not to be running, he starts it, and then he moves on to his `act` command.